Before merging a payments refactor, a tech lead named Dmitri wants to know whether Claude stayed quiet after the last push because it found nothing or because it held something back. He has been comparing old and new inline comments by hand.

The answer is in the review body. In Code Review, Claude's managed review service for GitHub pull requests, a later review that starts automatically focuses on recent changes, and when it leaves findings out as a result, the review body carries a sentence that counts them. Dmitri should look for one of two endings:

* "outside the scope of this re-review and not posted" counts findings on code unchanged since the last review.
* "found and not posted" counts nits (minor issues) and pre-existing findings (bugs older than the pull request).

Commenting `@claude review` gets him a review that reports those findings.